**`eager_partial_frames` and the `tool_call` label**

`eager_partial_frames` changes how often `shopping_agent_runtime`, the shopping agent's Messages API loop in anthropics/commerce-agents, emits `ui_partial` frames. A `ui_partial` event carries a component while its call is still streaming. The setting switches these frames from going out on structural changes to going out on every visible change. Separately, a tool call's `status` line reaches the host as the `label` of the `tool_call` event.